"Be maximally thorough" can hide outside the main prompt. A line like that, written to compensate for an older Claude model, may also sit in the description of a tool or inside a skill, where such patterns tend to recur. After a model change, a developer reviewing for stale wording should therefore include tool descriptions and skills in the scope of the prompt audit.